**POST actions on `/tasks/{task_gid}` in Asana**

`addProject`, `removeProject`, `addFollowers`, `removeFollowers` and `setParent` are POST actions under `/tasks/{task_gid}` that change an Asana task's relationships. The asana-api skill in anthropics/claude-tag-plugins lists the body `data` fields for each:

```
addProject       project; optional section, insert_before/insert_after
removeProject    project
addFollowers     followers (user gids)
removeFollowers  followers (user gids)
setParent        parent; optional positioning
```

A `gid` is Asana's string object key. For reading, `GET /tasks/{task_gid}/projects` lists the projects that a task belongs to.